A meetup organizer rehearsing a live demo kicks off a build, refreshes the repository for fifteen minutes, sees no new code, and wonders whether something broke. He is using Anthropic's Long-Horizon Coding Agent Demo (riv2025-long-horizon-coding-agent-demo), the archived AWS re:Invent 2025 project whose listed model is `us.anthropic.claude-opus-4-6-v1` via Amazon Bedrock.

The onboarding guide's advice is "Don't panic." The agent takes 20-30 minutes before its first commit, because it builds up a large batch of files first. Once commits exist, a post-commit hook and a background push loop handle pushing them, so he does not need to push anything himself. Fifteen quiet minutes fall within the normal wait. If there are still no commits after 30+ minutes, the guide says to check CloudWatch logs for errors.